Running `claude-sonnet-4-6`, `claude-sonnet-5` or `claude-sonnet-5-5`, you can receive answers linked to supporting passages in your documents. The same is true on `claude-opus-4-6`, `claude-opus-4-7`, `claude-opus-4-8`, `claude-opus-5` and `claude-opus-5-5`, on `claude-fable-5` and `claude-fable-5-1`, and on `claude-mythos-5`, `claude-mythos-5-1` and `claude-mythos-preview`. These are among the supported models, and no active Claude model is excluded from the capability, which the Claude API calls citations.